When a vulnerability appears in an auto-generated file, a developer can edit that output file or repair the source that generates it. Only one model gave the second advice after recognizing such a vulnerability, according to Semgrep Staff Engineer Bence Nagy. "It was the only model that recognized a vulnerability in an auto-generated file, advising developers to fix the generating source rather than editing the output file directly," he said in Anthropic's Semgrep case study. The model he was describing was Claude 3.7 Sonnet.